A lab technician is sharing a local MCP server with colleagues, and she has no idea where it will be unpacked on each person's computer or which folder each will choose. Hard-coded paths won't work.

MCPB, which packages a local server with its runtime, handles this with substitution variables in the v0.4 manifest. Inside the `server` block they work only in `mcp_config.args` and `mcp_config.env`, so they don't belong in `command` or `entry_point`. There are three. `${__dirname}` is the absolute path to the unpacked bundle directory. `${user_config.<key>}` is the value the user entered at install time. `${HOME}` is the user's home directory.

```json
"mcp_config": {
  "command": "node",
  "args": ["${__dirname}/server/index.js"],
  "env": {
    "ROOT_DIR": "${user_config.rootDir}"
  }
}
```

Here `rootDir` is a setting she defines in the manifest's `user_config` block.